# Troubleshooting: 400 error from Claude Opus 4.6 on Amazon Bedrock in Rust

**Symptom.** A Rust service using the Anthropic SDK calls `global.anthropic.claude-opus-4-6-v1` on Bedrock's `bedrock-runtime` endpoint and receives a 400 error. A teammate's Boto3 script is unaffected. The Rust client looks like this:

```rust
let client = bedrock::ClientBuilder::from_env()
    .region("us-west-2")
    .build()?;
```

**Rule out credentials.** The `bedrock` module comes from `anthropic::platforms`, and `ClientBuilder::from_env()` relies on the default AWS credential providers: for example `~/.aws/credentials`, or `AWS_ACCESS_KEY_ID` with `AWS_SECRET_ACCESS_KEY`. Running `aws sts get-caller-identity` confirms that your credentials work.

**Likely cause.** The builder sets no API version. The latest Anthropic SDK defaults to `2026-10-21`, and Claude models numbered 4.6 or lower don't support that version on Bedrock.

**Fix.** Add the header that these models require:

```rust
let client = bedrock::ClientBuilder::from_env()
    .region("us-west-2")
    .default_header("anthropic-version", "bedrock-2023-05-31")
    .build()?;
```

The call itself stays the same: assemble params with `MessageCreateParams::builder()` and send them with `client.messages().create(params).await?`.

**Why Boto3 differs.** Boto3, the AWS SDK for Python, calls the `InvokeModel` API with a body that you write, so the Anthropic SDK's default never applies. The version is a body field named `anthropic_version`, while the model is given separately as `modelId`:

```python
import boto3
import json

bedrock = boto3.client(service_name="bedrock-runtime")
body = json.dumps(
    {
        "max_tokens": 256,
        "messages": [{"role": "user", "content": "Hello, world"}],
        "anthropic_version": "bedrock-2023-05-31",
    }
)
response = bedrock.invoke_model(
    body=body, modelId="global.anthropic.claude-opus-5-6"
)
response_body = json.loads(response.get("body").read())
print(response_body.get("content"))
```

The reply's body is read and decoded as JSON before `content` is available. This script targets Claude Opus 5.6, a Covered Model, so its data retention requirement must be met before calling it.